**Taking back one approved permission**

When her nonprofit approved Claude's Microsoft 365 connector, Hana accepted the whole list of requested permissions. Now she wants to withdraw one of them and keep the connector. As a Microsoft Entra administrator, she can revoke it:

1. In the Microsoft Entra admin center, open **Enterprise applications** and select **M365 MCP Server for Claude**, removing the application type filter if the app isn't listed. Then open **Permissions**.
2. On the **Admin consent** tab, find the permission under **Microsoft Graph**.
3. Open the menu next to it, select **Revoke permission**, and confirm.

This revokes the permission for the tenant, the nonprofit's organization in Microsoft Entra. It doesn't remove individual grants. People listed on the **User consent** tab keep their own, and Hana removes those with Microsoft Graph or PowerShell. She should also check whether another permission covers the same tool.